Before a call with a possible buyer, a managing director glances at a target's profile and sees that every valuation ratio rests on past results. He wants to know what the company is worth against what it is expected to earn.

S&P Global's tear-sheet skill, part of its partner-built plugin in the anthropics/financial-services repository on GitHub, has a rule for this in its Investment Banking / M&A reference: "Forward multiples are mandatory when available." Forward multiples are labeled NTM, for next twelve months. Whenever the data tools return them, the Trading Comps table, which compares the company with its peers, must include them, in the rows EV/Revenue (NTM) and EV/EBITDA (NTM). The reference calls it a significant gap to show only trailing multiples when forward data exists, because bankers price deals on forward earnings. The obligation depends on the tools returning NTM figures.